The sidebar in the Claude Code desktop app, introduced with the redesign of April 14, 2026, puts every active and recent session in one place. From it a user can kick off work across multiple repos and move between those sessions as results arrive. The list can be filtered by status, project or environment. It can also be grouped by project, which makes sessions faster to find and resume.